**Security and Identity: identity refresh (Zoom plugin, Contact Center)**

The Security and Identity guidance in the partner-built Zoom plugin's Contact Center architecture document, published in Anthropic's knowledge-work-plugins repository, addresses two situations. For Zoom Contact Center app scenarios, it says to use explicit user/session identity refresh paths, namely `authorize` and `getAppContext`. For PWA (progressive web app) flows, it warns against depending on the `x-zoom-app-context` header.